The example prompt of Claude Code Action's weekly maintenance workflow, in the solutions guide `docs/solutions.md`, ends with two reporting instructions. Claude is to create a single issue that summarizes any findings from its maintenance checks. Commenting on open pull requests is an extra step that applies only if critical security issues are found.

```
Create a single issue summarizing any findings.
If critical security issues are found, also comment on open PRs.
```